An engineering lead at a freight logistics company has been asked to assess the Claude API for a system that sorts shipment exception reports across many warehouses. Management wants an evaluation period before committing, and he has spent an afternoon hunting for a button that starts one.

That button doesn't exist, because the Claude API has no self-serve trial. For organizations evaluating the API for enterprise use, the route is to contact Anthropic sales at claude.com/contact-sales and ask about a trial. Creating an account won't produce test funds either, as new accounts don't include free credits. If his team prefers to begin experimenting on its own, it can buy credits at `platform.claude.com/spending/billing` in the Claude Console, where the minimum is $5 USD, or claim the monthly API credits included in a Claude Max, Ultra, or Team plan if it has one.